**What assumptions should I avoid when building a chargeback pipeline on project tags?**

*Experienced with billing systems, new to Claude Enterprise.*

Avoid assuming that reports are instant or complete. Project tags are labels on claude.ai projects, such as `cost_code` set to `CC-4410`, that classify usage and cost, and the Admin API for setting them is in beta.

On timing, a tag change can take some hours to reach reports, so a report pulled right after an update may not reflect it yet.

On coverage, a project's tags count only for usage inside that project, and some usage has no project at all. They also count only in some Claude products, which the Claude Help Center article "Track spend by cost code with project tags" covers. Plan for spend that no project tag accounts for.